A website builder for small restaurants wants each owner's site to look distinct. Its "try another look" button used to rerun the request with more randomness. Claude Sonnet 5 does not accept `temperature`, and setting it returns a 400 error, so the button needs a new mechanism.

On Claude Sonnet 5, the recommended route to meaningfully different design directions across runs is to have the model propose options before building. This breaks its default visual style and hands control to the user. The prompt can say:

```text
Before building, propose 4 distinct visual directions tailored to this brief (each as: bg hex / accent hex / typeface, plus a one-line rationale). Ask the user to pick one, then implement only that direction.
```

The restaurant owner sees four directions, chooses one, and Claude Sonnet 5 builds that choice.